For prices and market data, Claude can draw on connector tools named `get_price`, `get_quote` and `get_time_series`, along with `get_technical_indicator` and `get_earliest_timestamp`. Three more share a prefix: `get_market_state`, `get_market_movers` and `get_market_cap`. A ninth is called `currency_conversion`. These belong to the 24 tools exposed by Twelve Data, a financial data connector listed in the Claude marketplace.